**Data Access audit logs: a Cloud KMS setting that starts off**

Data Access audit logs for Cloud KMS are what cause Cloud Logging to record each time Anthropic uses a customer's key under Claude's customer-managed encryption keys (CMEK). Google Cloud leaves these logs off by default. Two types are relevant to CMEK, Data Read and Data Write, and both belong in the on state before setup with Google Cloud KMS starts. They sit on the Google Cloud prerequisite list next to the Cloud KMS API and permission to create keys.